**Finding the Encryption keys section in the Claude Console**

*Claude Console, Data retention page, no encryption keys anywhere. What am I missing?*

Probably the dropdown menu at the top of that page. Open it and select **Organization**. That is the selection under which the Data retention page in the Claude Console shows the **Encryption keys** section for customer-managed encryption keys (CMEK). So the sequence is: open the Data retention page, set the top dropdown to **Organization**, and look for **Encryption keys**. Should the section still be absent with **Organization** selected, the cause lies elsewhere: your role doesn't include it, or CMEK isn't turned on for your organization.